# Four misconceptions about skipping the tool runner with the browser toolset

The browser toolset is a beta feature of Anthropic's Python and TypeScript SDKs. It connects Claude's browser use tool to a *driver*, the object that operates a browser. A custom driver subclasses `BetaAbstractBrowserToolset20260801`, and each action it offers, such as `navigate`, is called a *member*.

**"The toolset only works inside the tool runner."** The runner is a convenience. Your own loop can put the driver in `tools`, as `browser` in Python or `browser.toJSON()` in TypeScript, and reply to each member call through `tool_result` (TypeScript: `toolResult`).

**"If one click fails, the later actions are still worth trying."** The browser use tool forbids that. After a call fails, none of the calls that follow it in the same turn may be executed.

**"A call I never ran needs no reply, or any apology will do."** Every skipped call still receives a `tool_result`, and its wording is fixed: `Not executed: an earlier action in this turn failed.` The block also sets `is_error` to true and repeats the call's `toolset_name`. This is no extra burden invented for manual loops, because the tool runner sends an identical answer for the calls it skips.

**"A driver has to implement every member."** Anthropic's advanced example driver, `MyBrowser`, overrides only `navigate`, `screenshot` and `left_click`. What no driver can omit is the state report, `_browser_state` (TypeScript: `browserState`). Two parts of that example are not finished components: `backend` is a stand-in for your wrapper around a browser automation library such as Playwright, and the URL policy is only a sample.